One transient 429 can tear down an entire eval batch for a Claude app if the runner retries with no delay, and under rate limits such a loop raises cost where only the bill shows it. The remedy for 429 and overloaded responses is backoff with jitter plus a cap on attempts. Storing each attempt's retry count makes the gap between attempts made and attempts scored visible in the results.